For the second time this month, Omar, who owns a plumbing company, has moved a type of inquiry out of the rejected pile because he has decided he wants that work. He doesn't want to fix the same thing again next week.

The speed-to-lead skill in Anthropic's Small Business plugin tells Claude to record why whenever the owner overrides a sort. The note goes in the criteria stored in `qualification.md`, the file holding the owner's rules for which inquiries fit. The skill's example looks like this:

```
Updated: 2026-08-09 — residential emergency now qualified, not out of scope.
         Ray: "they turn into commercial referrals more than I thought."
```

The skill also sets a threshold: "An override that happens twice is a criteria change, not an exception." Since Omar has now overridden the same sort twice, Claude is to update the file so that he isn't correcting it every week.